**Our default workspace's encryption key was unusable for a while. Will Anthropic replay the organization webhook events we missed, and do I need to re-enable the endpoints?**

No to both. In the Claude API's organization webhooks beta, events that can't be delivered while Anthropic is unable to use your customer-managed encryption key are dropped, and they never arrive later. The endpoints that depend on the key remain enabled, and deliveries start again once the key is usable.

Your job afterward is to catch up. Confirm that each endpoint's `state` is `enabled`, then check the resources behind the events you use. For encryption key events, list your keys and validate each one. For customer-owned storage events, list your buckets and look at `status.healthy` and `status.last_checked_at` on each bucket that the daily check covers.